Disconnecting, reconnecting and redeploying have not made Claude notice a corrected `resource` value for an orchestra's sheet-music library. The developer looks for a way to flush the old settings.

There is none. For a connector on an MCP tunnel in Claude Enterprise, Claude's saved copy of OAuth metadata can't be cleared, and a change applies when Claude reads the metadata again at a sign-in. The copy doesn't affect the issuer and endpoints set in a Tunnel OAuth configuration.

With that configuration or with split metadata, Claude saves the MCP server's and the authorization server's metadata together:

* **Both reads succeed:** A sign-in triggers a reread of both if the copy is more than 5 minutes old.
* **Either read fails:** Claude can keep the copy for up to 24 hours, so a correction to either document has to wait.